With a summary block in hand and a few unsummarized turns set aside, an application has to reassemble the Claude conversation before asking the next question. The block goes at the front. Behind it come the turns that were set aside, identical to their stored form and still holding any thinking blocks. The new `user` message closes the list. This order is how a conversation resumes after keep-tail compaction, a beta feature of the Claude Messages API.